**Iteration count of a Claude agentic loop**

The iteration count of an agentic loop, the `while` loop that runs tools on Claude's behalf, is not fixed by your program. It might be one or it might be several, depending on how the model breaks the task down. Asked to set up a weekly standup for four weeks, `claude-opus-5-6` may take a single pass or more than one. Since each pass tests the response's `stop_reason` against `"tool_use"`, Claude API code needs no advance figure for the number of tool calls.